**Our average Claude API response time dropped nicely after my change. Can I report that we hit "p90 under 10 s"?**

An average doesn't answer that question. A target such as "p90 under 10 s" fixes a metric, meaning which wait is timed, and a percentile, here the 90th. Report against both as they were stated. If the metric is ambiguous, settle it: time to first token, time to first visible output and time to finish are different measures and can be many seconds apart.

Then check that your timing data covers enough tasks to show that percentile. Until it does, you can't say the result meets the target. Time the current setup beside the change in the same run, start from the changes that move p90, and state plainly whether each result meets the 10 seconds.